# How to serve a mixed-version Claude Desktop fleet from one bootstrap server

A bootstrap server is the HTTPS endpoint that returns each Claude Desktop user's configuration. These steps keep it correct when devices run different releases.

1. **Accept the request.** The app sends `GET` to the URL in `bootstrapUrl`, at whatever path you chose. Expect `Authorization: Bearer <token>`, or, in request-headers mode (configured headers instead of per-user sign-in), the value those headers supply. `If-None-Match` arrives when the app has a cached response.

2. **Read the client version.** It appears as `Claude/<version>` in the `User-Agent` header.

3. **Start from a base response.** This one uses the flat format:

```json
{
  "inferenceProvider": "gateway",
  "inferenceGatewayBaseUrl": "https://llm-gateway.example.corp",
  "inferenceCredentialKind": "interactive",
  "inferenceModels": ["claude-opus-5", "claude-sonnet-5"],
  "managedMcpServers": [{ "name": "internal-tools", "url": "https://mcp.example.corp/sse", "transport": "sse" }],
  "allowedEgressHosts": ["*.example.corp", "pypi.org"],
  "otlpResourceAttributes": { "user.email": "alice@example.corp", "team": "trading" },
  "expiresAt": 1778700000
}
```

4. **Compare each key with the caller's version.** In both published bootstrap schemas, every configuration key has an `x-availableInVersion` annotation giving the first release that reads it. Vary the response by version where you need to.

5. **Pick the right name for renamed keys.** For a device before Claude Desktop 19.28495.0, send the earlier name. The flat schema, `bootstrap-config-v1.schema.json`, lists four earlier names: `coworkEgressAllowedHosts`, `coworkSessionRetentionDays`, `coworkVmDiskSizeGB`, and `coworkVmIpv6Enabled`. Version 19.28495.0 and later also takes their newer names. The remaining two renamed keys, for endpoint detection and response (EDR), aren't part of the bootstrap schemas.